# Worked example: writing listings from furniture photos, May 2025

A secondhand furniture shop wanted short listings generated from photos already hosted on its website. The developer made four choices, each tied to a dated Claude Platform change.

**Model.** She picked Claude Haiku 3.5. It had been able to analyze images since February 24, 2025, when vision support was added to it.

**Sending the photos.** Her first plan was to download every picture and base64-encode it, which means converting the file to text for the request body. That step was unnecessary. URL source blocks, added to the Messages API on February 27, 2025, let a request point at an image or a PDF by its URL.

**Drafting the prompt.** She created a new prompt in the Claude Console and found its temperature, a sampling setting, at 1. A colleague's prompt saved in January still showed 0. Both values were expected: on February 24, 2025 the Console default for new prompts went from 0 to 1 to match the API's default, and saved prompts were left as they were.

**Caching a price lookup.** A pricing tool returned three blocks inside `tool_result.content`, and she marked the first for prompt caching, the feature that reuses prompt content. The API answered with a validation error. Since May 1, 2025, cache control had to sit directly in the parent `content` block of `tool_result` and `document.source`. Only a marker on the last inner block was tolerated, and the API applied that one to the parent for backward compatibility. She moved the marker to the parent block.